**If I build mixed-reality collaboration on the Zoom Video SDK in Unity, I can count on the wrapper supporting every feature, so no backup path is needed, right?**

You shouldn't count on that. The partner-built Zoom plugin for Claude, in Anthropic's `knowledge-work-plugins` repository, labels this Unity scenario in its `video-sdk` skill "Experimental mixed-reality collaboration," and it calls for an "Explicit fallback when wrapper feature parity is incomplete." Incomplete parity means that some features are not matched in the wrapper, and the fallback is the alternative path you define for those cases. The core of the scenario is integrating session media with custom rendering pipelines.